**The `"drop_block"` value and billing**

`"drop_block"` is a value of the Claude API beta setting `thinking.block_binding.prefix_mismatch_behavior`, enabled by the header `thinking-binding-controls-2026-08-01`. On a model with preserved thinking, such as Claude Mythos 5.1, it makes the API discard thinking blocks that fail the prefix check, and the request then succeeds. A block fails when, for example, `tools` or an earlier message changed after Claude produced it. You aren't billed for the discarded blocks, but dropping them can cost more.

```json
{
  "thinking": {
    "type": "adaptive",
    "block_binding": {"prefix_mismatch_behavior": "drop_block"}
  }
}
```